**I want a delegation timeline for a multiagent Claude Managed Agents session: who got assigned what, who reported back. What does the primary thread's stream give me?**

It gives you both the messages and the child-thread status changes. In Claude Managed Agents (beta), child-thread transitions in a multiagent session are cross-posted to the primary stream, so you see `session.thread_status_running` there when a child thread begins executing.

For the messages, read two events on the primary thread:

- `agent.thread_message_sent`: the agent that the session runs sent a task or follow-up message to another agent.
- `agent.thread_message_received`: an agent sent a report or question to the agent that the session runs.

In general, "sent" and "received" are relative to the thread whose stream carries the event.